**Can I slip `max_tokens: 0` cache refreshers into a Message Batches request on Claude Fable 5.1?**

*My batches share a long prefix and go out about every half hour.*

You can't. A keep-alive (re-sending the previous request with `max_tokens: 0` to refresh a prompt cache entry) is rejected inside Message Batches, and likewise when the request uses structured outputs through `output_config.format`. Streaming can simply be switched off for a keep-alive, but these two kinds of request can't be reshaped that way.

To bridge gaps of 5 to 60 minutes in those cases, use the 1-hour TTL and accept its 2× write price:

```json
"cache_control": {"type": "ephemeral", "ttl": "1h"}
```

The same holds for Claude Fable 5.2 and the Mythos counterparts of both models.